`/research-equity`, a command in the partner-built LSEG Financial Analytics Plugin in Anthropic's financial-services repository, opens its workflow with a step called "Gather Input". It tells Claude to ask the user for three things. The ticker symbol is required and must be in IBES ticker format, for example AAPL, MSFT or VOD. The forward period of interest is optional and defaults to the next 2 fiscal years. The third item is any specific focus area, such as earnings, revenue or dividends.